A staff engineer has been asked to shortlist AI coding assistants for her team and wonders which qualities mattered to another engineering organization that compared several of them.

Ramp, the financial operations platform, went through that comparison. Anthropic's customer story reports that Ramp's engineering team evaluated multiple AI coding assistants and found that Claude Code offered unique capabilities that matched its development needs. Two qualities stood out for the Ramp team: Claude Code's effective tool integration and its strong code suggestions. In the team's view, these set Claude Code apart from other AI models. The staff engineer can use those two points as criteria in her own trial, checking how well each candidate connects to the tools her team already runs and how good its suggested code is, while treating the ranking as Ramp's judgment.